**Decision guide: matching a question to an Omega Point capability in Claude**

The Omega Point connector lets Claude run the analytics of Omega Point, an investment intelligence platform, over a user's portfolio. The right capability depends on the question being asked.

**If the question is about where the portfolio stands during the day,** intraday positioning applies. It uses the latest intraday update to explore exposures and the drivers of profit and loss (P&L).

**When one stock has moved and the reason is unclear,** the stock move explainer is the match. It explains why a name moved today or over a window, drawing on factor decomposition plus live news.

**For finding securities with particular traits,** there is security screening, which searches by factor, thematic and risk characteristics.

**Where results must be measured against a benchmark,** Brinson attribution is the capability to request. It reports allocation, selection and currency effects versus that benchmark.

**For questions that go further,** Omega Point groups four capabilities under the heading of deeper analysis:

- historical stress tests
- a factor hedge finder
- earned-vs-bought analysis
- risk-model evaluation

The explainer and the screen both concern individual securities but start from opposite ends. A user who already has a name in mind and wants its move explained needs the stock move explainer. A user who has characteristics in mind and wants securities that fit them needs security screening.